Granting access to cost analytics without usage analytics is possible on Claude Platform on AWS, because the two reads are authorized separately. Both belong to the Usage and Cost Analytics API, both use `GET`, and both have the CloudTrail event type Data. A custom IAM policy that should permit only `GET /v1/organizations/analytics/cost` lists `ListAccountCost`. If the principal also has to call `GET /v1/organizations/analytics/usage`, the policy adds `ListAccountUsage`.